Two named arguments, `id` and `version`, go into `BetaManagedAgentsAgentParams::with()`, the typed object that the Anthropic PHP SDK offers for the `agent` argument of a Claude Managed Agents session. Both values are read from the agent returned by `$client->beta->agents->create()`.

```php
$session = $client->beta->sessions->create(
    agent: BetaManagedAgentsAgentParams::with(
        id: $agent->id,
        version: $agent->version,
    ),
    environmentID: $environment->id,
);
```

A shorter option, `agent: $agent->id`, passes only the ID. This `::with()` call is written for PHP SDK 1.0.0 or later; earlier versions require a `type:` argument on most `::with()` calls.